**Prerequisites for the `ant` worker on the Claude API**

The `ant` worker serves a Claude Managed Agents self-hosted sandbox (beta), and a first session with it on the Claude API needs four things:

- An existing agent, with its ID noted.
- A Linux or macOS worker host that has `/bin/bash` at exactly that path. Outbound HTTPS is the only network access the worker needs.
- A Claude API key, kept off the worker host because agent tool calls could read it there.
- The `ant` CLI or an SDK on your own machine, where you create sessions and read queue stats.